`aws-external-anthropic:ListAccountRateLimitIncreaseRequests` and `aws-external-anthropic:CreateAccountRateLimitIncreaseRequest` are the two IAM actions behind the **Request higher limits** button in the Claude Console for Claude Platform on AWS. The button goes through the AWS gateway, so the IAM principal that you sign in with must hold both. The List action makes the button visible, and lacking it the **Rate limits** page silently displays **Contact sales**. The Create action permits submission, and lacking it the form reports an error when you send.